How do you renew the server certificate by hand when the stack runs on three plain servers? A developer at a dental supply wholesaler asks this about the Claude Enterprise MCP tunnel that gives Claude the order database. It runs on Docker Compose, and the tunnel's setup component issued the certificate.

The answer is one command, run in the deployment directory of the first host only:

```bash
docker compose run --rm -T setup renew-cert --output=dir:/data --renew-before=720h
```

A successful run logs `certificate renewal completed successfully`. The two added hosts must not run the renewal. They get the new certificate by copying it from the first host. If the last setup run failed, setup has to run again before this command, and a wholesaler that issued its own certificate would renew that one instead.